**Certificates**, on a Claude Enterprise MCP tunnel's page in claude.ai, is where you confirm that a certificate authority (CA) is active when the proxy logs `tls handshake failed` for each request. Print the CA fingerprint and compare it with what **Certificates** shows. If your own CA was never added, ask an Owner to add it to the tunnel. A revoked or expired CA calls for replacing the tunnel's CA.